**Choosing between Claude Opus 5.6 and Claude Sonnet 5.6. Apart from price, do the basic specs differ?**

On these core specifications they line up. Each has a 1M-token context window, a 128K max output on the synchronous Messages API, and a reliable knowledge cutoff of October 2026. Adaptive thinking, where the model decides how much to think, is always on for both, and the effort parameter that steers it defaults to `medium` on the Claude API. Price is where they split: Claude Opus 5.6 is $4 input and $20 output per million tokens, while Claude Sonnet 5.6 is half that, at $2 and $10.